`client.messages.create` in the Anthropic Python SDK turns on the text editor tool when the tool's definition is included in `tools`. The call below uses claude-opus-5-6, caps output with `max_tokens=1024` and adds the optional `max_characters`, which controls truncation of viewed files and requires `text_editor_20250728` or later.

```python
client = anthropic.Anthropic()

response = client.messages.create(
    model="claude-opus-5-6",
    max_tokens=1024,
    tools=[
        {
            "type": "text_editor_20250728",
            "name": "str_replace_based_edit_tool",
            "max_characters": 10000,
        }
    ],
    messages=[
        {
            "role": "user",
            "content": "There's a syntax error in my primes.py file. Can you help me fix it?",
        }
    ],
)

print(response)
```